**How to Find Anthropic's Agreements and Data-Handling Policies as a Commercial Customer**

These steps apply to organizations using Anthropic's API, Console, Team plan or Enterprise plan. Everything mentioned is in the Commercial Customers collection of the Anthropic Privacy Center (privacy.claude.com).

1. **View and sign the DPA.** Anthropic has a Data Processing Addendum, abbreviated DPA, that commercial customers can both view and sign. Open "How do I view and sign your Data Processing Addendum (DPA)?" for the procedure.

2. **Check the reach of a zero data retention agreement.** If your organization has a zero data retention agreement with Anthropic, confirm which products it covers by reading "I have a zero data retention agreement with Anthropic. What products does it apply to?"

3. **Read the storage and training articles.** The length of time an organization's data is kept appears in "How long do you store my organization's data?", and Covered Models have a retention article of their own, "Data retention practices for Covered Models". For training, read "Is my data used for model training?" together with "How do you use personal data in model training?"

4. **Look up server location.** "Where are your servers located? Do you host your models on EU servers?" covers where Anthropic's servers are and takes up the question of EU hosting directly.

5. **Review the government request policy.** Anthropic describes how it handles requests from governments for information about users in "What is Anthropic's policy for handling governmental requests for user information?"